**Where a tool function's output goes**

Whatever a tool function returns has to reach Claude as a string. When an application using the Claude API runs a function that Claude requested, it converts the output to a string and places it in the tool result block sent back to Claude. A current-time function, for instance, yields a value such as "12:47:13". The field that receives this output is named `content`, and it sits alongside `tool_use_id` and `is_error`.

```python
"content": "12:47:13"
```